Datadog application keys, sent in the `DD-APPLICATION-KEY` header, inherit the role of the user who created them. The API reference in the `datadog-api` skill of Anthropic's claude-tag-plugins repository lists three common causes of a `403` response: a read-only user trying to mutate, an org-scoped key used in the wrong org, and a key lacking the `logs_read_data`, `monitors_write` or `incidents_read` RBAC (role-based access control) permission.

```
DD-APPLICATION-KEY: ${DD_APP_KEY}
```